Suppose a department head in a Claude Enterprise organization needs to see how their department uses Claude but shouldn't be made an admin. They can be assigned specific groups, departments, or cost centers and run reports on those alone, never on the entire organization. They won't see reports that others ran unless someone shares one with them. Claude Enterprise provides this through delegated access for smart reports.